`read:rbac_groups` and `write:rbac_groups` are the group scopes for Admin API user management on an Enterprise Admin API key. The first lets a key read groups and see who belongs to them. The second lets a key create, rename and delete groups, and also add members to a group or remove them from it.